Looking up something a customer asked, finding out whether a bug was reported earlier, checking what was previously said to a particular account, and gathering background ahead of drafting a reply are the four situations one skill in Anthropic's customer-support plugin is described as covering. That skill is customer-research. A user runs it by typing the command followed by the subject to investigate:

```
/customer-research <question or topic>
```